Luca is writing a generic Go wrapper that gives every resource in his company's Anthropic organization the same create, read, update and delete commands. It compiled for individual add-ons, but the build breaks when he points it at the catalogs they come in.

Those catalogs are plugin marketplaces, handled in the Anthropic Go SDK (anthropic-sdk-go) by the beta service `client.Beta.Organization.PluginMarketplaces`. Its method set does not mirror that of `client.Beta.Organization.Plugins`. The marketplace service has five methods, all under /v1/organizations/plugin_marketplaces: `Get`, `Update`, `List`, `ValidateArchive` and `ValidateRepository`. It has no `New` method and no `Delete` method, whereas the Plugins service has both.

Luca should drop the create and delete commands for marketplaces from his wrapper. He can keep the commands for reading, listing and updating, and add two for the validation methods.